Finance at a real estate listings company asks why description-writing costs showed up under an unexpected team. The developer has request logs but no link between them and the bill.

The link is the `anthropic-workspace-id` header on Claude API responses. A workspace is a division of an organization's API usage, and the ID in this header confirms which workspace's usage, cost and rate limits a request counted toward. It can be matched in two places. Rows from the Usage and Cost Analytics API have a `workspace_id` field, which ties logged calls to reported spending. Developer API keys in the Admin API have a `scope` field holding the ID of the workspace a key is scoped to, which shows the keys pointed at that workspace. Both fields use the same ID as the header for the default workspace too, so those requests need no special matching.